**Q: Can I ask Claude whether it'll rain where I'm going? Do I have to word it like a search query?**

Ordinary wording works. Claude can show current conditions and forecasts when you ask about the weather in a specific location. A direct question such as "What's the weather in Tokyo?" is fine, and so are casual ones like "Should I bring an umbrella today?" or "What's it like in Denver this weekend?"

What you see depends on the platform. On web and desktop, Claude can present a visual weather display, which requires web search to be enabled. In Claude for iOS and Android the visual doesn't render, and you get the same weather information as text in the conversation.